A developer of a board-meeting minutes tool on the Claude API stores a checksum beside each record of Anthropic staff viewing its content. The checksum shows that her own copy is unchanged, but she also wants a way to check the record that Anthropic serves.

Access Transparency offers that through the organization's transparency log, which is in beta. It is an append-only, signed record of Access Transparency events, the entries on the Compliance API Activity Feed that report human views and preservations of content. To detect alteration, she checks the log's inclusion and consistency proofs on her own infrastructure, independently of Anthropic's serving systems.

One limit applies: the events committed to the log are those recorded after the organization's transparency log is created. Her verification job should treat the log's creation as its starting point.